**I'm new to all this and curious: when I type a question into Claude for Desktop with my MCP server hooked up, what happens between pressing enter and seeing an answer?**

Six steps take place in a Model Context Protocol (MCP) host such as Claude for Desktop:

1. The client sends your question to Claude.
2. Claude analyzes the tools available to it (functions that your MCP server offers) and decides which one or ones to use.
3. The client executes those tools through the MCP server.
4. The tool results go back to Claude.
5. Claude turns the results into a natural language response.
6. That response is displayed to you.

With a weather server, a question about Sacramento leads to a tool call, and Claude writes its answer from what the tool returned.